**A migration checklist item: drop the tuned level**

When an application moves to a different Claude model, changing only the model name and keeping the effort value tuned earlier is a mistake. That value was measured on a model whose default effort may differ and whose levels may allocate tokens differently. The correct step on the Claude API is a new effort sweep of `output_config.effort`, starting at the default effort of the model just adopted.